# Worked example: one request through the self-hosted Agent Proxy

A Claude Code session on a self-hosted runner calls an internal inventory API at `inventory.example.com`. The organization runs the self-hosted Agent Proxy (public beta, requires Claude Tag). A Claude Tag bundle, meaning a named set of access such as connectors and allowed domains, applies to this session, allows the host, and has a credential set up for it.

1. **Decryption.** The proxy opens the request with its interception certificate authority (CA), which the sessions trust.
2. **Request hook.** If the organization installed a request hook, the hook sees the request first and can block it or answer it.
3. **Check.** The proxy sends Anthropic a check that describes the request, and Anthropic replies with what the proxy should do. The proxy lives in the organization's network, but some data from session requests reaches Anthropic, and this check is part of that data.
4. **Forwarding.** Anthropic allows the call, so the proxy adds the inventory credential and forwards the request from the organization's network.

The session used the API without being given the credential. It can still do anything that the credential permits, and it could read the credential if the inventory service repeated it in a response. The saved token should therefore be narrow in scope and short-lived.

Next, the session tries an HTTPS `git clone` from a host that appears in no bundle and in no directly added connector or domain. That request is refused. The same happens to any request for an unallowed host, apart from the Anthropic hosts allowed by default and clones that use Anthropic-managed git.

Two kinds of traffic skip some of the four steps: connections to the Anthropic API, and GitHub traffic with Anthropic-managed git.